A real estate agent has months of buyer calls and walk-through conversations saved from his Bota device. He likes the idea of asking Claude about them, but he wonders whether connecting an assistant could end with a file edited, sent to someone or erased, and whether Claude would go through his recordings unprompted.

The Bota plugin on the Claude marketplace is read-only. Through it, Claude can do three things with his Bota recordings: search them, read them and play them. It cannot change a recording, share one or delete one. Reading happens only on request, since Claude reads the recordings only when he asks about them. If he asks what a buyer said about the closing date, Claude can look that up in his recordings, and the recordings themselves stay as they were.